Organizations whose data is stored outside the US can't complete certain Bundle changes through the Claude Tag API (beta, Claude Enterprise only): adding repositories, adding plugins, and adding or updating credentials or domain entries. Each such attempt ends in HTTP `503`, a status that is usually temporary but here repeats whenever the request is sent. When retries of one of these changes all fail, end them and have the Anthropic account team confirm whether the organization's storage is located outside the US.